**Platform list for reusable Claude agents, please. Google Cloud included?**

Yes, through Claude Models on Google Cloud (Anthropic managed). Agent configurations in Claude Managed Agents, meaning the versioned definitions of an agent's model, system prompt, tools, MCP servers and skills, are supported on four platforms:

- Claude API
- Amazon Bedrock
- Claude Platform on AWS
- Claude Models on Google Cloud (Anthropic managed)

All four list the same status, Beta, and the same coverage, all models. Amazon Bedrock and Claude Platform on AWS are separate entries on that list. One caution applies to Amazon Bedrock: some parts of defining an agent work differently there, so check the Bedrock-specific Managed Agents guidance before reusing a setup written for the Claude API.